**Q: I don't have time to read a whole guide today. If I want to know whether Claude Code is paying off for my team, what are the main steps?**

The Claude Code ROI guide by Kashyap Coimbatore Murali, in `anthropics/claude-code-monitoring-guide`, concludes with four key steps:

1. Enable telemetry immediately, since even console output gives basic insights.
2. Set up Prometheus for real measurement, because dashboards and queries give the full picture.
3. Track both cost and productivity metrics, as both sides of the ROI equation are needed.
4. Use automated reporting for regular reviews, letting Claude generate the insights from your data.

The guide introduces this list by saying that measuring Claude Code's ROI "doesn't have to be complicated."